A school librarian, Dolores, uses a terminal chat that a volunteer set up over the catalogue. Whenever she moves to a new patron's question, or sees an error, she closes the window and relaunches everything.

The program is the Python client from the Model Context Protocol (MCP) "Build an MCP client" tutorial, built on Python MCP SDK 2.4.0 or higher, and its command-line chat has quicker controls. Typing `clear` at the `Query:` prompt starts a new conversation and prints `Conversation cleared.` Typing `quit` exits.

An error calls for no restart either. A failing query is reported on a line starting with `Error:`, and the session continues. The failed query is dropped from the history so that a follow-up doesn't send it again. If Dolores needs to stop immediately, Ctrl-C ends the client at once.